A freelance game designer named Tomasz is halfway through creating a Claude Console organization. After he types his address, a new box appears asking for a tax number. He doesn't have the number in front of him and considers typing a placeholder just to get past the screen.

No placeholder is needed. The tax or VAT ID field that appears during Claude Console organization sign-up is optional, so Tomasz can leave it empty. The field appeared because the address he entered is eligible for tax purposes, but that does not oblige him to fill it in. If he wants the ID on record later, he can log in to his API Console account, go to the Organization page (platform.claude.com/settings/organization), enter it there, and click "Save changes".